**Post-incident report: the weekly digest that kept arriving**

**Summary.** For three Mondays after a contractor left, a summary job he had built continued to run. The job used Claude Managed Agents through Claude Models on Google Cloud (Anthropic managed), the Claude API that Anthropic runs and that a Google Cloud project reaches.

**Timeline.** The platform team removed the contractor's Google Cloud access on his last day and closed the ticket. Nobody looked at what his identity had created. That included one scheduled deployment (a beta Managed Agents feature on this offering) and one session that was still running.

**Cause.** Access is verified once, when a session or a deployment is created. No further check happens while either one runs, so the revocation had no effect on work already under way. The deployment fired on schedule each week without confirming that its creator still had access.

**Remediation.** The team archived the deployment. Pausing or updating it would have been the other ways to stop it. The session needed a sequence of its own:

1. An engineer sent it a `user.interrupt` event and made sure that no `user.message` event followed.
2. She waited for its status to read `idle`.
3. Because nobody needed the session anymore, she deleted it. Archiving was the alternative.

**Action items.**

- The offboarding ticket now has a required step: list and review every session and deployment that the departing user created.
- The same step was added to the service account rotation procedure, since sessions and scheduled deployments created by the old identity also continue after it loses access.